**Getting access to the Safety Cases API on Google Cloud**

Calling the Safety Cases API on Claude Models on Google Cloud (Anthropic managed) through a predefined role requires `roles/claude.admin`; User and Viewer grants are not enough. The authorization is organization-wide, spanning all workspaces rather than one. Cases are handled by `complianceReviewCases.get`, `complianceReviewCases.list` and `complianceReviewCases.update`. Notices at `GET /v1/compliance/review/notices` depend on `complianceReviewNotices.list`, and review items depend on `complianceReviewItems.get`. These five are the compliance permissions in Google Cloud IAM.